**Viberate's Claude plugin is Spotify-only, right?**

No. The Claude marketplace listing for the Viberate music data plugin names seven sources that its data spans: Spotify, YouTube, TikTok, Instagram, Deezer, Shazam and radio. Spotify is the one platform that appears in the plugin's tool names, in `get_artist_spotify_playlists` and `get_track_spotify_playlists`, but the stated coverage is wider than that. By the listing's account, the plugin offers streaming numbers, social metrics, playlist placements, audience geography and chart rankings for millions of artists and tracks across those six named platforms plus radio.